**Is any Claude Compliance API integration aimed at application security?**

*Most of the integrations I've read about hunt for leaked data. I run AppSec, and I care more about how our engineers build with Claude and where security decisions get made. Anything for me?*

Pi Security fits that need. It uses the Claude Compliance API, the interface through which security platforms monitor Claude activity, to understand how engineering teams build with Claude: the tasks they delegate, the workflows they follow, and where security-relevant decisions happen. With that understanding, Pi's agentic application security guidance reflects real development practice and catches risk earlier in the software development lifecycle (SDLC). The Compliance API is available to Claude Enterprise plans and Claude Platform customers.